**Q: I got a GPLv3 binary with a written offer for its source code. May I pass a copy to a friend with just that offer attached?**

GPLv3 section 6(c) allows that within limits. You may convey individual copies of the object code, meaning the non-source form, with a copy of the written offer to provide the Corresponding Source, which is the source code needed to generate, install, run and modify the work.

This alternative is allowed only occasionally and noncommercially. It is also available only if you received the object code with such an offer in accord with subsection 6(b), the option for physical products shipped with a written offer. The wording appears in THIRD_PARTY_NOTICES.md in the anthropics/skills repository, which reproduces GPLv3 as the license for FFmpeg 7.0.2.